**Q: Do I have to turn on some safeguard so a stray `terraform destroy` doesn't wipe my Anthropic resources?**

For some resources the safeguard is already there. The Anthropic Terraform provider gives certain resources deletion protection, and it's on by default, so you don't opt in. While it's on, `terraform destroy` stops with an error rather than archiving or deleting the resource.

Don't assume it covers everything, because only some resources have it. Each resource's reference page on the Terraform Registry (https://registry.terraform.io/providers/anthropics/anthropic/latest/docs) lists its arguments and attributes. Where protection isn't blocking the destroy, the normal effect happens, and for an `anthropic_workspace` that's a permanent archive.